A follow-up agent session needs two kinds of information from saved notes: what earlier work covered and what it found. The note produced in the first session of the Claude Cookbook's memory demo (context engineering notebook, March 20, 2026) carried both. Coverage came from a header naming the documents read plus the line "Session status: COMPLETE — all four reviews read, notes synthesised". Findings came from headed sections for each organism. The agent stored this as `/memories/aging_model_organisms_comparison.md` using `memory_20250818`, the Claude API tool for persistent notes kept in application-managed storage.